Looking up one model from a shell takes a URL and two headers when the request goes to the Claude API. Here the model is `claude-opus-5-5`, the key comes from the variable `ANTHROPIC_API_KEY` and follows the word `Bearer`, and the version string is `2026-10-21`:

```bash
curl https://api.anthropic.com/v1/models/claude-opus-5-5 \
    -H 'anthropic-version: 2026-10-21' \
    -H "Authorization: Bearer $ANTHROPIC_API_KEY"
```

This curl command calls the Models API endpoint named Get a Model, whose path template is `/v1/models/{model_id}`.